In the Claude for Manufacturing plugin, one skill can produce output that another skill consumes. Chain 4 contains such a producer-consumer pair, with `breakdown-diagnosis` feeding `daily-production-report`. The same relationship also holds for a skill that sits outside every named chain. The skill that feeds `trade-study-report` directly, by handing over a manifest of the CAD variants it generated in Autodesk Fusion, is `design-space-explore`.